**Keys and selection announcements for screen reader users of Claude Code**

Pressing Enter on a partly typed command stopped running it unless you had arrowed to it; typing the full name also worked. Up and Down stepped through suggestions for `/` and `@`, and Ctrl+C emptied a prompt's text field. The current selection was also stated in `/diff`, in tabs, and in MCP questions and forms. Claude Code 2.1.345 delivered these improvements on December 10, 2026, for screen reader mode.